`tabs` is a snapshot, not a delta. In each `browser_state` block (the tab report for the Claude API's browser use tool, `browser_toolset_20260801`), it lists all tabs open after the call, including untouched ones. The array may be empty when no tab is open. Otherwise exactly one entry carries `"active": true`, and the rest can omit the field:

```json
{
  "type": "browser_state",
  "tabs": [
    { "tab_id": "tab-1", "title": "Documentation", "url": "https://example.com/docs" },
    { "tab_id": "tab-2", "title": "Pricing", "url": "https://example.com/pricing", "active": true }
  ]
}
```